# True or False: Five Assumptions About the Latest Claude Models

**"Every Claude model bills prompt cache reads at 10% of the base input price."** False. Claude Opus 5.6, Claude Opus 5.5, Claude Sonnet 5.6 and Claude Sonnet 5.5 charge 5%, while Claude Fable 5.2 and Claude Fable 5.1 charge 2.5%. The 10% rate applies to other models.

**"Thinking on Claude Opus 5.6 is controlled with `budget_tokens`."** False. That field belongs to extended thinking, the manual mode with `thinking.type` "enabled", which is deprecated on Claude Opus 4.6 and Claude Sonnet 4.6 and not accepted on later models. Claude Opus 5.6, Claude Fable 5.2 and Claude Sonnet 5.6 use always-on adaptive thinking, where the model chooses how much to think and effort steers it. Claude Haiku 5.5 also supports adaptive thinking.

**"Switching models can change the default effort."** True. On the Claude API, Claude Fable 5.2 defaults to `high`, and Claude Opus 5.6, Claude Sonnet 5.6 and Claude Haiku 5.5 default to `medium`. Any other level must be set explicitly.

**"The most expensive model has the most recent knowledge."** False. Claude Fable 5.2, like Claude Haiku 5.5, has a June 2026 reliable knowledge cutoff (the date through which knowledge is most extensive and reliable) and a June 2026 training data cutoff (the broader range of data used). Both dates are October 2026 for Claude Opus 5.6 and Claude Sonnet 5.6.

**"128K output tokens is the ceiling everywhere."** False. It is the synchronous Messages API limit for all four latest models. The Message Batches API allows up to 300k with the `output-300k-2026-03-24` beta header on Claude Haiku 5.5, Opus 5.5, Opus 5, Opus 4.8, Opus 4.7, Opus 4.6, Sonnet 5.5, Sonnet 5 and Sonnet 4.6.